Before a build ships, a release manager fills in a list of third-party files with the owner and terms of each. He reaches two files in a project taken from Anthropic's claude-quickstarts repository and needs to know what to write in those columns.

The files sit in `sandbox/openshell-skills` in the `managed-agents/self-hosted-sandboxes/openshell-policy` quickstart. They are the policy advisor guide of NVIDIA OpenShell, the sandbox software that the quickstart builds on, copied unmodified from OpenShell v0.1.2. The copyright line reads "Copyright (c) 2025-2026 NVIDIA CORPORATION & AFFILIATES", and the terms are the Apache License 2.0.

He can confirm this in two places. The license is in a `LICENSE` file in the same `openshell-skills` directory as the guide files, and there is also a `NOTICE` file at the project root.